Research into a country's VAT, GST or sales tax, its tax authorities and jurisdictions, filing forms and calendars, and withholding tax on payments is done from official sources by the Arfiti plugin's tax-researcher agent. Payroll questions, covering taxes and contributions with their brackets and ceilings, the authorities an employer pays, and statutory per-diem and mileage limits, go to payroll-specialist, also working from official sources. Turning a balance sheet or trial balance into structured account lines mapped to the entity's chart of accounts, and detecting what further data is needed, belongs to balance-sheet-analyzer, the third agent in this Claude marketplace plugin.